`com.anthropic.core.JsonValue` holds a JSON value in the Anthropic Java SDK for the Claude API, and its static `from(...)` method is the most direct way to get an instance. For primitive JSON values, the method handles four kinds of input: `null`, a boolean, a number and a string.

```java
import com.anthropic.core.JsonValue;

JsonValue nullValue = JsonValue.from(null);
JsonValue booleanValue = JsonValue.from(true);
JsonValue numberValue = JsonValue.from(42);
JsonValue stringValue = JsonValue.from("Hello World!");
```

Each result can be supplied where the SDK accepts a `JsonValue`, such as the second argument of `putAdditionalBodyProperty()`, which should receive only trusted input data.